**Operator-only authentication and a new operator service account**

Operator-only authentication decides whether a newly selected operator service account can bill on its own in Linked billing (Claude Platform OAuth, beta). The operator is the account that bills an app's linked customers. After a developer changes it, requests made as the new account can still bill those customers, unless operator-only authentication has been turned off. With it off, only customers' own access tokens can bill. Requests made as the earlier account, or with a customer access token that the back end already holds, stop billing customers shortly after the change.